**User OAuth for Zoom's MCP servers**

User OAuth is the primary documented authentication path for Zoom's Model Context Protocol (MCP) servers. The zoom-mcp skill in the partner-built Zoom plugin for Claude names it as the expected auth model for the Zoom MCP servers bundled with the plugin. The plugin's README has users export bearer tokens before using those servers, and the placeholder for the Zoom MCP token names a user OAuth access token:

```bash
export ZOOM_MCP_ACCESS_TOKEN="your_zoom_user_oauth_access_token"
```